**Q: If I give a Claude Managed Agents agent access to my inbox, I assume it has to see my token or API key. Is that how vaults work?**

No. Managed vaults in Claude Managed Agents (beta) protect the credentials that agents use to log in to outside services, such as OAuth access and refresh tokens, API keys and personal access tokens. Shahboz Ibragimov, a business development representative on Anthropic's Japan team, wrote on October 16, 2026 that in his setup the agent never sees the credentials. Access is also scoped: each agent's deployment uses only the vaults that its job needs. If he wants to cut access off, he can revoke it in one step.